**Can I have both thinking summaries and token estimates in one stream?**

*Someone on my team insists you always have to choose. We use a mix of Claude models.*

Your teammate is right for most models and wrong for two. The estimates are the `estimated_tokens` values that the `thinking-token-count-2026-05-13` beta header adds to `thinking_delta` events on the Claude API, and they depend on both the model and the `display` value:

| Model | `"summarized"` | Any other `display` value |
| --- | --- | --- |
| Claude Opus 5.6, Claude Sonnet 5.6 | Estimates arrive | Estimates arrive |
| Other models | No estimates | Estimates arrive |

So summaries plus estimates works on Claude Opus 5.6 and Claude Sonnet 5.6, where the summary itself arrives only after the reasoning ends. On a model like Claude Opus 4.7, estimates require a value other than `"summarized"`.